# The turn span in Managed Agents

For Managed Agents sessions, the Claude API reports an agent's work in OpenTelemetry spans named `anthropic.session.turn`, of kind `INTERNAL`. One turn covers what the agent does on a session thread in response to a single trigger, such as a message.

## Boundaries

The thread's state sets the span's limits: the turn begins when the thread enters `running` and finishes when the thread leaves it. A message that the agent reads partway through also forms a boundary, closing the current turn and opening another. Threads that use async tools are the exception, because there the new message joins the turn in progress.

## Contents

A turn span can have six kinds of children:

* `anthropic.model_request` spans.
* One `anthropic.compaction` span for each compaction that completes in the turn.
* A tool span each time the API runs a tool in the turn, with some exceptions. Its name is a fixed name followed by the tool name, as in `anthropic.tool_use bash`.
* MCP client spans, other than those for tool calls.
* Another `anthropic.session.turn` span for each turn on a different thread that this turn, or its reply, starts.
* One `anthropic.session.outcome_evaluation` span per iteration of an outcome evaluation that this turn starts.

## Status

`OK` on a span means that the step completed, and `ERROR` means that it failed. An unset status marks a step that stopped without doing either. A turn's status is unset in two situations: a `user.interrupt` event ends the turn, or a new message ends it before the agent has given its final response.